`between_tools` is where a thinking-off integration should land on Claude Sonnet 5.5. It is the lowest thinking setting the model offers, runs it without up-front thinking, and is accepted only at `high` effort or below. The request field looks like this:

```text
thinking: {"type": "between_tools"}
```

While switching, strip out any prompt wording that tells the model not to think. With `between_tools`, such instructions make Claude Sonnet 5.5 more likely to write internal XML tags into its visible output.